A report that shows role names next to Connector permissions in a Claude Enterprise organization needs two endpoints. The beta Connectors API's List Connector RBAC Roles call supplies only an ID for each role, in `rbac_role_id`. To turn that ID into a readable `display_name`, call Get RBAC Role, using a key that holds the scopes which that second endpoint needs for itself.